"Not available on our platform" is the note an audiobook company's developer is about to write beside a speed option for a chapter-recap feature on the Claude API. The evidence is a cached table of platform availability kept in the repository.

That table alone is not enough in a measured latency search. An option wrongly included gets tested, and the eval's numbers can reject it. An option wrongly excluded is never run, so a skip is the one decision the eval never gets to correct.

The developer therefore fetches the documentation page for that lever (the search's word for a change that may reduce latency) and confirms there that it is unavailable. If the page agrees, the lever goes in the plan's list of what is out, on its own line with the reason beside it. Otherwise it joins the levers to be considered like any other.